**I plan to parse whatever the Chief of Staff agent's runway calculator returns. What format and field names should I expect from simple_calculation.py in claude-cookbooks?**

Expect JSON. According to the CLAUDE.md of the Chief of Staff agent, a Claude Agent SDK example in Anthropic's claude-cookbooks repository, `simple_calculation.py` outputs JSON with five fields: `monthly_burn`, `runway_months`, `total_runway_dollars`, `quarterly_burn` and `burn_rate_daily`. The script is a quick financial metrics calculator for runway and burn rate analysis. You get that output from a call such as this one, which passes the total runway and then the monthly burn:

```bash
python scripts/simple_calculation.py 10000000 500000
```